**Q: I'm reviewing our retry logic for the Claude API. Our requests use server tools, and we fall back to another model on refusals. If the API turns down the credit token on a fallback credit retry, is there anything to watch for when we try again?**

Watch for running server tools twice. That is the pitfall when recovering from a rejected fallback credit retry, which is a retry after a refusal whose credit token the Claude API did not accept. The recovery pattern on Claude Platform is to step down through simpler retries, and it is meant to get past the rejection without a second run of the server tools. In your review, check each retry step against that goal. Anthropic's example "Recovering from a rejected fallback credit retry" covers this case.